"Payment Processing with Compliance" is the sample skill that Anthropic's "The Complete Guide to Building Skills for Claude" uses to show domain-specific intelligence. It first fetches transaction details via MCP and checks sanctions lists, jurisdiction allowances and risk level. Processing then branches on the result:

```markdown
### Processing
IF compliance passed:
  - Call payment processing MCP tool
  - Apply appropriate fraud checks
  - Process transaction
ELSE:
  - Flag for review
  - Create compliance case
```

An audit trail follows, logging all compliance checks, recording processing decisions and generating an audit report.